**Zoom webhook URL validation**

URL validation for a Zoom Team Chat webhook fails when the endpoint responds in the wrong format, according to the Team Chat troubleshooting guide of the Zoom plugin for Claude in the anthropics/knowledge-work-plugins repository. The correct response is a JSON object with two fields, `plainToken` and `encryptedToken`, where the second holds an HMAC-SHA256 hash:

```javascript
{
  "plainToken": "xyz123",
  "encryptedToken": "hmac_sha256_hash"
}
```

A generic acknowledgement is marked as incorrect:

```javascript
{ "success": true }  // Wrong!
```